**Every web fetch call goes out to the live site, doesn't it? I'm planning to have Claude read a fast-changing status page.**

Not necessarily. The web fetch tool on the Claude API caches results to improve performance and cut redundant requests, so what comes back may be older than what the URL serves now. The cache is managed automatically, and its behavior may change over time.

For a rapidly changing page, skip the cache by setting `use_cache` to `false` (the default is `true`):

```json
{
  "tools": [
    {
      "type": "web_fetch_20260309",
      "name": "web_fetch",
      "use_cache": false
    }
  ]
}
```

This parameter needs `web_fetch_20260309` or a later version such as `web_fetch_20260318`. Microsoft Foundry deployments hosted on Azure support only `web_fetch_20250910`, so they can't use it. Bypassing the cache adds latency, so reserve it for fast-changing sources or for users who explicitly ask for fresh content.